A proposal to change how Model Context Protocol (MCP) tools are discovered, invoked or managed over their lifecycle, with no connection to annotations, falls outside the annotation group's remit. Annotations on resources rather than tools are also followed elsewhere, unless the work directly intersects with the design of tool annotations. These two exclusions come from the charter of the MCP Tool Annotations Interest Group.